Claude Models on Google Cloud (Google managed) may not have a user profile immediately after you create it. A new profile, created in an organization on the Claude API or on Claude Platform on AWS, can take a minute or more to reach the platform. For that reason, create the user profile when the end customer signs up, not right before that customer's first request.